# User Profiles for Platforms Built on Claude

A platform, in Anthropic's usage, is a business that builds a product on Claude and offers it to people outside its own company. Those outside companies and individuals are the platform's end customers. When a platform serves many end customers, their requests all come from one Claude organization, and Anthropic needs some way to distinguish one customer's activity from another's.

User profiles supply that distinction. A user profile assigns an opaque identifier to a single end customer, and the platform includes the identifier in every request that it makes on that customer's behalf. With the ID attached, Anthropic can separate each end customer's traffic from the rest.

The practical benefit appears when something goes wrong. If one end customer misuses the product, a restriction or ban can be applied to that customer's user profile instead of to the platform's whole organization.

The feature is aimed at platforms that put Claude into a product or service used by people beyond their own company. In some cases user profiles are required, and one such case is when Anthropic has told a platform to use them. A company that is the only user of its Claude access, with no outside customers, has no need for them.

Developers have two starting points. One is Anthropic's user profiles guide. The other is a command in Claude Code, which should be run in the latest version:

```
/claude-api user-profiles
```